`is_error` set to `true` on a `user.custom_tool_result` event is how a client ends a custom tool call early in Claude Managed Agents with async tools (beta). The field is `isError` in Java and PHP and `IsError` in C# and Go. Stop the work in your own code first. Then send the event with text stating that you stopped the call and whether you know the outcome. The calling script receives the error, and the agent's other scripts continue. For a call that still awaits your confirmation, deny it and send no result.